**Building one report that lines up Security posture results from five organizations side by side. Do I need a lookup table to match controls between them?**

No lookup table is needed. A control's identifier in Security posture is the same for every organization, so the single sign-on control is `sso_enabled` in all five. Join on that value. Each control also has a display name, which suits the row labels in your report.

The Compliance API's current-results endpoint reads one organization per call. For every control it lists, it gives the identifier in `id`, the display name in `display_name`, and the result in `rating`. The response leaves out some controls, so your join should tolerate a missing row.